**Q: I lean heavily on worktrees, diff review and running several sessions at once in Claude Code Desktop. Do I lose any of that if I move my sessions into WSL?**

You keep all three. When Claude Code Desktop on Windows runs a Code tab session inside a WSL 2 distribution, these features work:

- Parallel sessions
- Side chats
- Visual diff review
- Branch and pull request status
- Worktrees

They're backed by the git and toolchain inside the distribution, which needs `git` installed. Other features do have limits in WSL sessions: plugins aren't available, the integrated terminal or connectors may be missing, the file pane may be view-only, and attachments may be limited to images.